Section 3 (Grant of Patent License) of the Claude for Financial Advisors Contributor License Agreement (CLA), v2.2, has the Contributor grant a patent license to Anthropic and recipients of software it distributes. The license is perpetual, worldwide, non-exclusive, no-charge, royalty-free and irrevocable except as Section 3 itself states. It covers the right to make, have made, use, offer to sell, sell, import, and otherwise transfer the Work, meaning products Anthropic owns or manages. It applies only to claims licensable by the Contributor that are necessarily infringed by the Contribution alone or combined with the Work it was submitted to.